# Annotated transcript: following the effort level through a research session

Below is the `messages` history of a tool-using assistant whose top-level effort is `high`. It uses per-message effort, the Claude API beta (header `mid-conversation-output-config-2026-07-01`, supported models only) that changes the level with a `system` message holding empty `content` and `output_config.effort`.

| Index | Message | Level in effect |
| --- | --- | --- |
| 0 | `user`: a question | `high` |
| 1 | `assistant`: final answer | `high` |
| 2 | `system`: effort `low` | pending |
| 3 | `user`: a follow-up | `low` starts |
| 4 | `assistant`: calls a tool | `low` |
| 5 | `user`: `tool_result` only | `low` |
| 6 | `system`: effort `high` | pending |
| 7 | `assistant`: calls a tool | `low` |
| 8 | `user`: `tool_result` only | `low` |
| 9 | `assistant`: final answer | `low` |
| 10 | `user`: a new question | `high` starts |

**Index 2** follows an `assistant` turn, so its level begins at the next `user` turn with new input, which is index 3.

**Index 6** follows a turn made only of `tool_result` blocks, which is not new input. Index 8 is not new input either, so `high` waits until index 10. Had an effort message come directly after a `user` turn with new input, Claude's reply to that very turn would have used its level.

Each effort message was appended after everything already sent, and both keep their indexes on later requests. Relocating one, deleting one or inserting one earlier invalidates the thinking blocks after it on models with preserved thinking; `prefix_mismatch_behavior` sets how the API treats those blocks. If an effort message stood beside a `system` message with content, the two would both have to obey the placement rules for mid-conversation system messages.